**Inline agents in a workflow run and the model they use**

Inline agents are agents that a workflow defines for itself in Claude Managed Agents (beta). A workflow run, the background execution of an agent-written program, can use inline agents, predefined agents named in `workflows.predefined_agents`, or a mix. When nothing is listed, the workflow defines every agent in the run. An inline agent always takes the model of the agent that the session runs, so a different model requires creating an agent and listing it. This applies to the `multiagent_20261001` type, which isn't available on Amazon Bedrock.

```json
{
  "multiagent": {
    "type": "multiagent_20261001",
    "workflows": {
      "type": "enabled",
      "predefined_agents": [{ "type": "agent", "id": "agent_01Lm4cV8yQ2tNs7XbKdR5h" }]
    }
  }
}
```